A recipe app's Java backend runs on laptops, a test server and production. Its developer keeps editing a constants file to change the key and the address that requests go to, and has twice shipped the wrong one.

The Anthropic Java SDK, the Java library for the Claude API, accepts these settings from outside the code. Three options cover the credential and base URL, and each has three forms:

| Builder method | System property | Environment variable | Default |
| --- | --- | --- | --- |
| `apiKey()` | `anthropic.apiKey` | `ANTHROPIC_API_KEY` | None |
| `authToken()` | `anthropic.authToken` | `ANTHROPIC_AUTH_TOKEN` | None |
| `baseUrl()` | `anthropic.baseUrl` | `ANTHROPIC_BASE_URL` | `"https://api.anthropic.com"` |

Each machine can export its own variables, and one line reads them:

```java
AnthropicClient client = AnthropicOkHttpClient.fromEnv();
```

With no base URL set, requests go to `https://api.anthropic.com`. Neither credential option has a default value.